**Q: Claude Java SDK, adaptive thinking: what do I have to wrap the config in before passing it to the request builder?**

Nothing. `MessageCreateParams.Builder` has an overload of `.thinking(...)` that takes a `ThinkingConfigAdaptive` directly, so there is no union type to construct by hand. Build the config and pass it in:

```java
import com.anthropic.models.messages.MessageCreateParams;
import com.anthropic.models.messages.ThinkingConfigAdaptive;

MessageCreateParams params = MessageCreateParams.builder()
    .model("claude-opus-5-6")
    .maxTokens(16000L)
    .thinking(ThinkingConfigAdaptive.builder().build())
    .addUserMessage("What is 27 * 453?")
    .build();
```

Adaptive thinking is the mode where Claude chooses when and how much to think, and it is recommended for Claude 4.6+ models. Both imports come from `com.anthropic.models.messages`, the package used with `client.messages()`.